Dxdocs is one of the items included in DevExpress Blazor Components, a plugin in the Claude marketplace. The plugin's listing says that Dxdocs connects to `api.devexpress.com`. It appears under "What's included" alongside the plugin's skills, among them `devexpress-blazor-ai-chat`, `devexpress-blazor-charts`, `devexpress-blazor-combobox`, `devexpress-blazor-gauges`, `devexpress-blazor-grid` and `devexpress-blazor-pivot-table`.